`await super.close()` runs ahead of the backend shutdown when a TypeScript driver for Claude's beta browser toolset overrides `close`. Calling the base class first means that no call is still using the browser when it closes. Anthropic's example then closes `backend`, your wrapper around a browser automation library, only if it isn't closed already:

```typescript
override async close(): Promise<void> {
  await super.close();
  if (!this.backend.closed) {
    await this.backend.close();
  }
}
```

The Python example follows the same order with `super().close()`.